# Decision guide: what each kind of cluster needs for Claude Managed Agents sandboxes

Any Kubernetes cluster that hosts self-hosted Claude Managed Agents sandboxes needs gVisor-capable nodes, the Agent Sandbox controller and a network plugin (CNI) that enforces NetworkPolicy. The installing machine needs `helm` 3 or newer and `kubectl` 1.27 or newer. How the cluster meets its share depends on where it runs.

**If the cluster is GKE,** the controller is an add-on, enabled with `gcloud beta container clusters update CLUSTER --enable-agent-sandbox`. The nodes come from a GKE Sandbox node pool (`--sandbox type=gvisor`), which Autopilot provisions itself. The `cma-sandboxes` Helm chart asks the cluster whether the add-on serves `v1alpha1`, `v1beta1` or both, because that varies by GKE version.

**If the cluster is EKS,** install the upstream controller with its extensions. Give sandboxes a node group that is labelled and tainted `cma.anthropic.com/sandbox-node=true`, with gVisor's `runsc` installed and registered as a containerd handler named `runsc`. Setting `platform: eks` makes the chart register the `gvisor` RuntimeClass against that group. For the CNI, use Cilium or the VPC CNI with network policy enabled.

**If it is neither,** you need the upstream controller, a NetworkPolicy-enforcing CNI and a RuntimeClass for gVisor or another sandboxed runtime. Put that RuntimeClass's name in `runtimeClass.name`.

**Which controller version fits?** The chart works with upstream release v1.0.1 and with the add-on of GKE 1.35, 1.36 and 1.37. Regard a move to a new version as a change to the sandbox boundary, since the controller creates all sandbox pods in all namespaces of the cluster.